**Following an agent run from start to finish (Claude Agent SDK)**

An application that embeds an agent needs a way to see session events, Claude's output, tool results, live deltas and the final outcome. The Claude Agent SDK for Python and TypeScript delivers all of this as one stream of typed messages during the agent loop. Session lifecycle events arrive as `SystemMessage`, Claude's content blocks as `AssistantMessage`, and tool results as `UserMessage`. Raw streaming events arrive as `StreamEvent`, provided partial messages are switched on, and the end of the loop as `ResultMessage`. These five are the core types, and they span the whole lifecycle.